**Checking that an identity provider works with Claude**

An MCP server that lets each person sign in with OAuth depends on an identity provider, the service managing user accounts, that works with Claude. Compare yours with the requirements in Claude's authentication guide first, ahead of any building. Look at how the provider recognizes apps like Claude. The older method, Dynamic Client Registration, continues to work with Claude, though it's deprecated in the MCP specification. The recommended method, and the one that a provider ideally supports, is Client ID Metadata Documents, abbreviated CIMD.